"Will an automated reviewer understand how this function fits with the rest of the program, or will it only read the lines I edited?" Mei, who maintains an open-source charting library, asks this before trying a review tool on a change to a widely shared helper.

The CodeRabbit plugin for Claude Code performs what its marketplace listing calls context-aware analysis, and the listing names two methods. One is AST parsing: an AST, or abstract syntax tree, represents code by its structure instead of as plain text. The other is codegraph relationships, meaning the connections between pieces of code. These two methods are where the plugin's context comes from. To try it on her helper change, Mei installs and authenticates the CodeRabbit CLI, which is a prerequisite, and runs `/coderabbit:review` in Claude Code.